**I just edited the instructions on one of our Claude Tag Bundles. I assume the sessions that are open right now pick up the new text immediately?**

They do not. When you change a Bundle's instructions with the Update Bundle endpoint (`POST /v1/organizations/claude_tag/bundles/{bundle_id}`) in Anthropic's beta organization API, sessions that are already running keep the instructions they started with. The new instructions are used by sessions that start after the change. If one session began before your update and another began after it, the first continues under the old instructions while the second follows the new ones.